**Specification: a Stop button for a Claude Managed Agents session**

*Action.* Pressing Stop sends a `user.interrupt` event through the TypeScript SDK:

```ts
await client.beta.sessions.events.send(session.id, {
  events: [{ type: 'user.interrupt' }],
})
```

*Progress display.* The button's state follows `processed_at`, the ISO 8601 field carried by every event on the stream and set when processing of that event finishes. A client-sent event such as `user.interrupt` or `user.message` shows `null` while earlier events are ahead of it. The interrupt normally appears as queued first and as processed afterwards.

*Budget pause.* One case produces no echo. When the session is paused at its budget, the interrupt is accepted and ignored, and it never shows up on the stream. The button must not wait for either appearance in that state.

*Completion.* The screen reports that the turn is over only on one of two events:

```ts
for await (const event of stream) {
  if (event.type === 'session.status_terminated') break
  if (
    event.type === 'session.status_idle' &&
    event.stop_reason.type !== 'requires_action'
  ) break
}
```

Seeing the status `idle` is insufficient. The `stop_reason` on the most recent idle event settles the question, and `requires_action` means the loop keeps reading.

*Connection loss.* Leaving this loop without hitting a `break` is not completion. A quiet stream can be ended by the server with no error raised, and a stream can also throw. In both situations the client opens a new stream with `events.stream()`, reads the history with `events.list()`, dedupes on event ID, and resumes tailing. It repeats that routine each time a stream stops before one of the two events above.